# Smart Summary from Unsupported to Running: The States in Sequence

The Zoom Meeting SDK for Windows reports the state of Smart Summary, Zoom's AI-generated meeting summary feature, through four callbacks. They are laid out here from least available to fully active, as handled in the Zoom plugin example in Anthropic's knowledge-work-plugins repository.

**Not supported.** `onSmartSummaryStateNotSupported()` takes no arguments. It means the meeting doesn't support smart summary, and the account may lack the feature.

**Supported but disabled.** `onSmartSummaryStateSupportedButDisabled` delivers an `IMeetingEnableSmartSummaryHandler*`. When its `IsForRequest()` returns false, the current user can turn the feature on directly by calling `EnableSmartSummary()`. The example reads a true result as another user's request, on which the host should decide.

**Confirming the enable action.** A separate callback outside the four states, `onSmartSummaryEnableActionCallback`, covers the confirmation dialog for enabling. Its `IMeetingEnableSmartSummaryActionHandler*` supplies text through `GetTipTitle()` and `GetTipString()`. The app displays the tip and then calls `Confirm()` or `Cancel()`.

**Enabled but not started.** `onSmartSummaryStateEnabledButNotStarted` passes an `IMeetingStartSmartSummaryHandler*`. A false `IsForRequest()` lets the app call `StartSmartSummary()` directly, while the example treats true as a request to start from another user.

**Started.** `onSmartSummaryStateStarted` signals that the summary is active. Its argument, an `IMeetingStopSmartSummaryHandler*`, offers `StopSmartSummary()`. The pointer is `nullptr` whenever the current user can't stop the summary, so the example checks it before use.